# A conversation about PR Steward ownership and billing

A developer and an engineering manager discuss PR Steward, the agent that pushes fixes to open GitHub pull requests. It is in public beta on Team and Enterprise plans.

**Developer:** I already use auto-fix and the `/steward` command for failing checks and review comments. What changes with PR Steward?

**Manager:** Identity and billing. Auto-fix and `/steward` run in your own sessions, act as you, and count against your own usage. PR Steward acts as the Claude GitHub App, and the organization gets the bill.

**Developer:** How is that bill calculated?

**Manager:** By tokens, drawn from the organization's usage credits. PR Steward has no spend limit of its own until one is set, and only someone with an Owner role can set it.

**Developer:** Could I turn it on for our organization myself?

**Manager:** Only if you have an Owner role or the Claude Ship Admin permission in our Claude organization.

**Developer:** Suppose it's on and I want it to leave one pull request alone.

**Manager:** Remove the `claude-pr-steward-watching` label from that pull request, or comment `@claude stop` on it. Either action stops PR Steward there.

**Developer:** And if I'd like less of it on everything that I open from now on?

**Manager:** On claude.ai, go to **Settings > Code** and find **PR Steward**, at https://claude.ai/settings/claude-code#pr-steward. From there you can turn it off or limit it on the pull requests that you open later.